**I'm a beginner building an agent for lecture recordings: extract the audio, resize slide photos, and read the words on them. Which tools do I look for?**

Each of those jobs has a pre-installed tool in a Claude Managed Agents (beta) `cloud` sandbox:

* **Audio and video:** `ffmpeg` processes both.
* **Images:** ImageMagick handles manipulation, through the `convert` and `identify` commands.
* **Words in pictures:** this is called optical character recognition (OCR), and `tesseract` does it.

Note the language condition on the last one: `tesseract` comes with English language data, which matters if any slides are written in another language. The agent can call these tools right away in a `cloud` environment. Self-hosted sandboxes are different, since they offer whatever your worker provides.